# Timeline of Stage 1 in the doc-coauthoring Skill

The doc-coauthoring skill, in Anthropic's anthropics/skills repository, calls its first stage Context Gathering. Its stated goal is to "close the gap between what the user knows and what Claude knows", so that Claude can give smart guidance later. The skill lays the stage out in the following order.

**First: five meta-context questions.** These are questions about the document itself. Claude asks what type of document it is, who the primary audience is, what impact it should have on someone reading it, whether there is a template or specific format to follow, and what other constraints or context matter. Shorthand answers are welcome, and so is dumping information in whatever way suits the user.

**Second: the info dump.** Once those are answered, Claude encourages the user to get out all their context without organizing it. The requested topics are background on the project or problem, related team discussions or shared documents, why alternative solutions aren't being used, organizational context (team dynamics, past incidents, politics), timeline pressures or constraints, technical architecture or dependencies, and stakeholder concerns.

**Third: clarifying questions.** When the user signals that the initial dump is done, or after substantial context has been provided, Claude generates 5-10 numbered questions based on gaps in the context.

**Fourth: the exit condition.** Enough context has been gathered when Claude's questions show understanding, meaning that it can ask about edge cases and trade-offs without needing basics explained.

**Last: the transition.** Claude asks whether the user has more context to provide or whether it is time to draft. A user who wants to add more may do so, and Stage 2 begins when they are ready.